**I added my proxy variables to settings.json on the remote Linux box. Do I have to restart everything in Claude Desktop, or will the SSH session notice?**

Start with the smallest step and escalate only if it fails. Once the proxy or CA certificate variables are in `~/.claude/settings.json` on the remote machine, try these in order:

1. Resend your message to Claude in the current session.
2. If that still fails, start a new session.
3. If the new session fails too, check whether another file on the remote machine sets a proxy or CA variable.

The third check matters because a value from another file can take precedence over the one in `settings.json`.